**Worked example: a project management agent on the Anthropic API**

Anthropic's May 22, 2025 announcement of four beta API capabilities, presented together with Claude Opus 4 and Sonnet 4, sketched an illustrative project management agent. Each of its jobs maps to one capability.

**Referencing tasks and assigning work.** The agent uses the MCP connector with Asana, where MCP means Model Context Protocol. Once the request has the server configured, Claude automatically connects to it, retrieves the available tools, and reasons about which tool to call and what arguments to pass. It keeps executing tool calls agentically until the result is sufficient, manages authentication and error handling, and returns a response with the data integrated.

**Bringing in reports.** Relevant reports are uploaded through the Files API.

**Analyzing progress and risks.** This job falls to the code execution tool, with which Claude runs Python in a sandboxed environment to produce computed results and data visualizations. Anthropic describes the tool as turning a code-writing assistant into a data analyst that cleans datasets, iterates on visualizations and derives insights inside API calls. The company also said that the Files API would integrate with this tool, so that Claude could process uploaded files during code execution and produce files such as charts and graphs in its response. A dataset uploaded once could then be analyzed across multiple sessions without re-uploading.

**Controlling cost.** Extended prompt caching, which keeps prompts cached for one hour, holds costs down while the agent maintains context. For long prompts, Anthropic claimed reductions of up to 90% in cost and up to 85% in latency.